A workplace analyst wants sensor readings from her company's Zoom Rooms. Her engineer assumed that `room:master`, with its long list of management APIs, included every read API too, yet the sensor call is not there.

It is listed under a different classic Zoom OAuth scope, `room:read:admin` ("View all users' Zoom Rooms information"). Scopes are named permissions that an app requests. In the classic scopes reference of the Zoom plugin in anthropics/knowledge-work-plugins, `room:read:admin` has several APIs that `room:master` lacks, including:

- Get Zoom Room sensor data
- List all Zoom Room Tags
- List released workspaces by timeout
- List calendar services, List calendar resources by calendar service and Get a calendar resource by ID
- the Zoom Rooms background image library APIs, such as List Zoom Rooms background image library contents

For sensor data, the engineer requests `room:read:admin`.